# Code review: `app.sendMessage` in an MCP App view

A TypeScript view script for an MCP App that renders in Claude (a view is one rendered instance of the app's UI) came in for review. Here `app` is an `App` from `@modelcontextprotocol/ext-apps`, and `status` is an element in the view.

```ts
await app.connect();

async function send() {
  try {
    const { isError } = await app.sendMessage({
      role: "user",
      content: [{ type: "text", text: "Plan three dinners from my list." }]
    });
    if (isError) return send();
    status.textContent = "Claude read your request.";
  } catch {
    status.textContent = "The message wasn't sent.";
  }
}

send();
```

**Trigger.** `send()` runs as soon as the view loads, so the user has no reason to expect what happens next. Move the call into a click or key-press handler. Putting it on a timer would be wrong too.

**Retry.** Calling `send()` again after an error is a retry in code, which an MCP App shouldn't do. Claude can refuse messages that arrive quickly one after another, and for a short time after the user declines a message it can refuse later ones. Delete the recursive call and leave the new button usable, so that trying again is up to the user.

**Success text.** "Claude read your request." claims something the view can't know. A result without an error can come back before the user has agreed to the message, and it says nothing about their decision. "Continue in the conversation." is accurate.

**Catch text.** The promise rejects when the MCP Apps SDK stops waiting, which by default is after 60 seconds. Claude can still have the message after that point, so "The message wasn't sent." may be false. Use "The request couldn't be confirmed." instead.